A climbing gym's route-description tool occasionally produces a strange paragraph, and the developer wants an identifier for the offending call. He knows that the Claude API uses a `request-id` header, so he looks for that name and comes up with nothing useful. The tool calls `claude-opus-5-6` with the OpenAI Python SDK.

That setup uses OpenAI SDK compatibility, Anthropic's layer that accepts OpenAI SDK calls at `https://api.anthropic.com/v1/`, mostly for testing and comparing models. In this layer the Claude API request ID travels in `x-request-id`, a fully supported header that takes the place of `request-id`. The fix is to log that header next to each saved description:

```python
def log_call(route_name, headers):  # headers: the HTTP response headers
    print(route_name, headers["x-request-id"])
```

Code written for OpenAI that already reads `x-request-id` keeps its lookup, and the value it gets is Claude's request ID.